If repository preparation hangs on a self-hosted runner for Claude Code cloud sessions (a public beta on Team and Enterprise plans), check the runner's Claude Code version. Releases earlier than v2.1.229 could get stuck at that step on a credential prompt. The prompt came from Git Credential Manager, whose sign-in dialog the runner's clone and fetch suppress with `GCM_INTERACTIVE=never`.